A deployment name or an application inference profile can be how a Claude Code user selects a model. In that case, the user should ask the person who manages the name whether it points to Claude Opus 5.5, Sonnet 5.5, Haiku 5.5, Fable 5.2, or something later. Those are the models required by Code Mode, an experimental and off-by-default feature where Claude makes tool calls by writing JavaScript for Claude Code to run.